Taking the new release down on Kubernetes, before an older self-hosted Claude Managed Agents release is redeployed, follows a fixed order: the component that manages sandboxes, then the sandbox pods, then the servers. That first component is the dispatcher, deployed as `cma-dispatcher`. Repeat the `-n cma` commands in every environment's namespace, and set `$server` to the name of the server's Deployment.

```bash
kubectl -n cma scale deployment cma-dispatcher --replicas=0
kubectl -n cma wait --for=delete pod -l anthropic.com/role=dispatcher \
  --field-selector=status.phase=Running --timeout=2m
kubectl -n cma delete pod -l anthropic.com/role=sandbox
kubectl -n cma-server scale deployment/$server --replicas=0
kubectl -n cma-server wait --for=delete pod -l anthropic.com/role=server --timeout=90s
```